# Flashcards: An `ant` Login Shared with Claude Code and the SDKs

These cards cover the OAuth profile, a saved login with a short-lived token, that `ant auth login` creates in Anthropic's `ant` CLI.

**Front:** After login, which callers authenticate with no further setup?
**Back:** Later `ant` commands and SDK calls, including a bare `Anthropic()` client.

**Front:** A shell script reads `ANTHROPIC_API_KEY` itself. Does the login help it?
**Back:** No. It gets nothing from the profile. Setting that variable in the environment is the API-key method, which is distinct from OAuth login.

**Front:** Do Claude Code and the Claude Agent SDK resolve profiles the way `ant` does?
**Back:** Yes, with one exception: `CLAUDE_CONFIG_DIR` is set and that directory contains its own profile.

**Front:** How is that separate profile named?
**Back:** `claude-code-` and eight characters.

**Front:** Which command shows the credential in use?
**Back:** `ant auth status`. It names the credential source and profile that won, and lists an `expires` time and the `Config dir`.

**Front:** Can a script use the exit code of `ant auth status` as a health check?
**Back:** It shouldn't. The command reports status only.

**Front:** What can go wrong with token renewal when Claude Code's Bash sandbox is on?
**Back:** A sandboxed call can't save the renewed token, and the user may then have to sign in again.

**Front:** What avoids that, and when is it done?
**Back:** Once the `expires` time in `ant auth status` has passed, the user types this in Claude Code first, because `!` runs the command outside the sandbox:

```
! ant models list
```